Low adoption, unshared work and missing visibility are the recurring AI complaints of revenue leaders, by Anthropic's account. In the company's conversations with them, it hears that half of a team barely touches the AI already available, that top sellers create skills and prompts nobody else picks up, and that leaders cannot see usage or spend. Anthropic described these shared challenges on September 15, 2026, in "Building an AI-native revenue organization."